Tool use is supported in Claude in Amazon Bedrock on the `bedrock-mantle` endpoint, which serves the Messages API on AWS-managed infrastructure. That support includes five named tools: the Bash tool, the Browser use tool, the Computer use tool, the Memory tool, and the Text editor tool. The server-side tools are a different matter. Code execution, web search, web fetch, and advisor are all unavailable on `bedrock-mantle`.